An extra Read step between viewing a file with `grep` and editing it was removed in Claude Code 2.1.160. Once a file has been viewed that way, the Edit tool can go ahead without a separate Read. This holds for single-file `grep`, `egrep` and `fgrep` commands, which from that release count as satisfying the read-before-edit check.